**A `system`-role message and the prompt cache**

A message with `"role": "system"` adds an instruction to a Claude Messages API conversation that is already under way. It works only on models that support mid-conversation system messages. Put it directly after a user turn, and leave it at that position in every request that follows. The prompt cache for everything before the message stays valid.

```python
messages = [
    {"role": "user", "content": "Help me plan a trip to Lisbon."},
    {"role": "assistant", "content": "Happy to. How many days?"},
    {"role": "user", "content": "Four days."},
    {"role": "system", "content": "Give all prices in euros."},
]
```

This Python list introduces a currency rule after the second user turn.